**Worked example: three requests to the Agility CMS plugin for Claude**

Suppose a developer has added the Agility CMS plugin from the Claude marketplace. The plugin is for finding, writing, publishing and modeling content in Agility CMS, building pages and wiring up front ends. It operates through the official Agility CMS MCP server, with the permissions of the developer's own Agility account. The developer brings three requests, and each matches one of the plugin's skills.

*Request 1: "How is content structured in this instance?"* This is the kind of question from a developer or architect that content-modeling is meant for. The skill can explain the structure of an Agility CMS instance, and it can also design or change that structure, which includes fields, containers, content models, component models and page models.

*Request 2: "Fix how our website renders rich text from Agility CMS."* A repair to a website front end that reads from Agility CMS is a task for build-frontend, which both builds and fixes such front ends. Beyond rich text, it covers rendering images, linked lists and components, fetching pages and content, and caching and revalidation on publish.

*Request 3: "Review these headlines against our brand guidelines."* Here brand-voice is the match. It writes or reviews copy so that the text fits an organization's brand voice and guidelines. Headlines are one of the formats it handles, alongside calls to action, meta descriptions, social posts, emails, articles and website copy.